An unfamiliar row called `third-party` appears in a freight-forwarding company's list of Claude plugins in use. Nobody remembers installing a plugin by that name, and the developer who keeps the list is about to filter it out as noise.

The row may be the company's own work. After the session change of November 20, 2026 reached a chat in Chat and Cowork unified, the Claude Enterprise Analytics API did not get the names of some plugins that Anthropic did not make, such as an organization's own. In the Get Plugin Usage endpoint, those plugins could appear under the `plugin_name` value `third-party`.

Dropping the row could therefore discard real use of in-house plugins. The developer should keep it, label it as plugins without a reported name, and read the named in-house rows as possibly incomplete.